**A judge for every pull request**

Running a Claude app's eval on each pull request calls for a grading model that is cheap and quick, and `claude-haiku-5-5` meets that need. Criteria subtle enough to be lost on a weaker judge justify paying for `claude-opus-5-6`, while `claude-sonnet-5-6` sits between the two as the balanced pick. These roles hold for single-output (pointwise) scoring and for two-output (pairwise) comparison alike. One restriction covers all three: avoid letting the exact model whose outputs are being evaluated act as its own judge.